**If I run `/cim` in the Investment Banking plugin with no company after it, Claude is supposed to ask me first, right?**

Right. The `/cim` command, which drafts a Confidential Information Memorandum in Anthropic's anthropics/financial-services repository, covers both cases in its instructions:

```
If a company name is provided, use it. Otherwise ask the user for the target company and available source materials.
```

When you supply a name, as in `/cim [company name]`, Claude is instructed to work with that company. When you leave the name out, the command directs Claude to come back to you with questions about two things: which company is the target of the memorandum, and what source materials you have available.